**Group-based channel scopes in Zoom Team Chat**

`team_chat:read:list_groups:admin`, `team_chat:write:groups:admin` and `team_chat:delete:group:admin` are the granular OAuth scopes for Zoom Team Chat's group-based channel endpoints. In order, they match "List channel members (Groups)", "Invite channel members (Groups)" and "Remove a member (group)". All three are listed only in their `:admin` form. The partner-built Zoom plugin for Claude, found in anthropics/knowledge-work-plugins, includes them in its granular scopes reference.